Infobip Documentation, a plugin on the Claude marketplace for searching and browsing Infobip docs from Claude, lists a single tool. The tool is named `explore`, and it is the only entry under the "Tools" heading of the plugin's marketplace page at claude.com/marketplace/plugins/infobip-documentation. The plugin as a whole covers Infobip's product documentation, API guides, setup instructions and release notes.